**Q: Could someone show me what to actually write when I put Claude Tag in charge of an ongoing job? I keep staring at a blank message box.**

A: Cover three things: the goal, what Claude owns, and what it brings to you. Here is an example for a launch:

> "The goal: we launch on October 14 with no open blockers. You own keeping us unblocked until then. Read the tracker and these channels. When something is stuck, find out whether we need information or a decision. Get the information yourself. Bring me anything about scope, timeline, or a real trade-off, grouped twice a week."

Post your version in the channel where the work lives, after connecting the tracker, channels and docs that Claude needs to read.